An internal tools developer at a publishing house wants to show the notes that colleagues write when they accept a security risk in the company's Claude organization. At minimum, he would like an icon on rows that have a note.

The Compliance API's Activity Feed supplies neither. Its `org_security_control_attestation_updated` activities record changes to attestations, the values saved for controls on the Security posture page. Comments saved with an attestation are not recorded, and no mark shows that one exists.

Comment edits are not distinguishable either. Changing a comment takes a new save, and the feed records it like any other save with the same value. That is `action` `renewed`, with `status` equal to `previous_status`. On or before October 23, 2026 (UTC), such a save can also appear as `changed`. His tool can label these rows "saved again", but cannot claim from the feed that a comment was edited.